Registration for a medical-device sales conference opens on Monday, and the vendor of its session-recommendation bot planned to do all launch paperwork on Sunday night. The bot lets exhibitors link their organizations and pay Anthropic for their own requests through Linked billing, a beta feature of Claude Platform OAuth.

That schedule is too tight. Publishing can ask for a DNS record proving control of the app's domain, and a DNS change may take as long as 48 hours to take effect. Unless Anthropic invoices the vendor's organization for API usage, a review follows as well.

The record is available ahead of publishing. On the app's page in the Claude Console, the checklist has a **Prove your domain** step where the developer sets the homepage and receives the DNS record. Adding that record well before Monday lets the wait pass early.